**Q: Opportunity areas and recommendations sound like the same thing to me. How does the synthesize-research skill tell them apart?**

In the synthesize-research skill of Anthropic's product-management plugin, they are two separate parts of the synthesis, with different content and different ranking. Opportunity areas are drawn from the findings and cover which user needs are unmet or underserved, where current solutions fall short, and what new capabilities would unlock value. They are prioritized by potential impact.

Recommendations are specific and actionable. They say what to build, change or investigate further, and they are tied back to specific findings. Their ranking adds a second criterion, since they are prioritized by both impact and feasibility.